A product manager comes back from two days off having missed a review, and she also needs to get a follow-up call on the calendar. With the Webex Suite MCP, listed in the Claude marketplace as Webex for Claude, she can do both by asking Claude. For meetings, the listing says a user can view upcoming and past meetings, check who attended and their status, create or update a meeting, get meeting summaries, and access recordings and transcripts. To catch up, she could adapt one of the listing's sample prompts, "Show me the transcripts from yesterday's product review." To book the follow-up, the listing offers a model request as well: "Schedule a 30-min call with my team on Friday at 2pm."